An event coordinator built a catering sign-up form with Claude. Until now she has collected meal choices by email and typed them in herself, because she worried that giving forty colleagues access would let someone rearrange the form.

The Contributor sharing level for Claude artifacts fits this case. Contributor lets someone use an artifact, save what they enter in it, and comment, without editing the artifact itself. When she shares the form at the Contributor level, colleagues can pick a meal, have their choice saved, and leave a comment about seating, while the form's design stays as she made it.

On Enterprise plans, this also works for colleagues whose custom role lacks the Artifacts capability. They can open artifacts shared with them, comment, and change data up to the Contributor level, and that remains their limit even when they are shared as an Editor.